Diego builds an add-on that suits both people who chat with Claude and programmers who work in Claude Code. He wants to know whether those two audiences will go looking for extensions in the same way or separately. Anthropic addressed this on September 25, 2026, when it announced the directory submission portal for plugins, the packages of MCP connectors, Agent Skills, or both that are the main way third parties extend Claude. It said that one discovery experience would roll out across Claude and Claude Code over the coming weeks. This was a forward-looking statement, with no exact date given. Once Diego's plugin is live, usage analytics show its installs by product surface and version.